**A grace period of at least 30 s for worker containers**

Thirty seconds is the minimum wait between sending SIGTERM to a self-hosted Claude Managed Agents worker and hard-killing it. The wait lets a stopped container upload the agent's memory changes, and it helps only if the signal becomes a cancellation. Go code cancels the context, Python code cancels the task behind `run()` or `handle_item()`, and TypeScript code aborts the `signal`:

```typescript
process.once("SIGTERM", () => controller.abort());
process.once("SIGINT", () => controller.abort());
await new EnvironmentWorker({ client, workdir: "/workspace", signal: controller.signal }).handleItem();
```

The wiring is manual because no handlers ship with `EnvironmentWorker`.